Tomasz is writing his own Model Context Protocol (MCP) client and copies a short sample request for listing a server's shared data, with only a method name and a cursor. He wonders whether something that small is a complete message.

It isn't. In the MCP 2026-07-28 specification, every request MUST carry the required `_meta` request metadata fields, and that covers `resources/list` (discover resources) and `resources/read` (fetch a resource's contents). The specification's resource examples drop `_meta` purely to stay short.

The `_meta` request metadata consists of these keys:

- `io.modelcontextprotocol/protocolVersion`
- `io.modelcontextprotocol/clientInfo`
- `io.modelcontextprotocol/clientCapabilities`

Tomasz should have his client attach the required `_meta` fields to each request it sends, and treat any sample without them as abbreviated.